An engineering director is asked to approve an agent that responds to production anomalies overnight with nobody starting it. He wants to know what keeps it from doing more than it should.

The closing-the-loop play in Anthropic's AI-native SDLC playbook separates detection from response. Detection stays deterministic: a script with no model involved watches a metric against control bands, which are thresholds around its rolling baseline. Claude is invoked only once a band is breached, and the response tier sets what it may do.

Several controls hold those limits. Tier boundaries are enforced from version-controlled config, with permissions and managed settings denying production access. Invocations, findings and triage decisions are logged with a timestamp. A service owner triages and approves findings, resulting changes go through the normal PR review gate, and any runbook the agent may trigger was approved in advance.